**Q: In a non-interactive Claude Code run, a plugin finishes installing in the background partway through, yet the session doesn't pick it up. Can I change that, and why isn't it automatic?**

Set `CLAUDE_CODE_ENABLE_BACKGROUND_PLUGIN_REFRESH` to `1`. In non-interactive mode, Claude Code then refreshes its plugin state at turn boundaries once a background install has completed.

```bash
export CLAUDE_CODE_ENABLE_BACKGROUND_PLUGIN_REFRESH=1
```

The refresh is off by default because it has a cost. It alters the system prompt in the middle of the session, and that change invalidates prompt caching for the turn where it happens. Enable it when having the newly installed plugin available mid-run is worth losing the cache on that turn.